Stderr should stay attached to the runner in a Claude Code self-hosted environment (public beta, Team and Enterprise plans). When the wrapper script or the child Claude Code process exits non-zero, the runner posts the last lines of stderr to the session and prints them in its own log. The session's user sees those lines, so a wrapper must not print secrets there, and `set -x` should be removed before deployment. Redirecting stderr doesn't stop sessions from running, but the runner then reports a failure with the exit code alone.